At startup Claude holds just a Skill's metadata. After a request triggers the Skill, Claude also holds the instructions from the `SKILL.md` body. If the task goes on to need a bundled resource, that is accessed last. Spreading the load over these three moments keeps the context window filled only with what is relevant right then. Agent Skills on Claude Platform, which are directories of instructions, code and reference material, call this design progressive disclosure.